New to a team that builds a translation-review agent, a developer is trimming a colleague's production settings file into one for quick experiments. His copy uses the in-memory store, and he is unsure what to enter for pool size, polling, and the various database addresses.

He can drop those lines. A self-hosted Claude Managed Agents server uses its database settings only with `store.backend: postgres`, the sole exception being `store.backend` itself. The PostgreSQL-only group consists of:

* the connection strings `store.database_url`, `store.control_database_url`, `store.listen_database_url`, and `store.migrate_database_url`
* `store.migrate_grant_to`
* `store.pool_max_conns` and `store.event_poll_interval`
* the encryption settings `store.credentials_encryption_key`, `store.allow_unencrypted_credentials`, and `store.credentials_encryption_keys_retiring`

With `memory`, the default backend, none of these applies, and a restart erases whatever the experiment produced.